**An empty-handed result in a resumable batch**

A refused request in a Claude Message Batch gives the developer nothing to send back for resuming, and a request that stops early can do the same. Neither outcome means the feature was configured wrongly. Code that builds the next batch should confirm that a token exists before trying to read it, and should route tokenless results to separate handling. This holds even when the request enabled Resumable Messages with the `resumption-2026-10-08` beta header and the `resumption` field.